**Tracking down a wrong memory (Python)**

An agent keeps applying an outdated formatting rule that it saved in an earlier Claude Managed Agents session. The fix doesn't require another session, since memory stores (beta, persistent text documents) can be managed straight through the API. That access also supports review workflows and seeding a store in advance. To locate the faulty entry, print each item's type and path:

```python
page = client.beta.memory_stores.memories.list(store.id, path_prefix="/")
for item in page.data:
    print(item.type, item.path)
```

The server sets the ordering and keeps it stable. The Python method used is `client.beta.memory_stores.memories.list`.